**I'm reviewing the Docfarm plugin's tool list before adding it to Claude. Which tools cover hosting, uploads, links and tracking?**

Eight of the tools on Docfarm's Claude marketplace listing fall in that group. Going by their names, `host_html_content` concerns hosting, while `get_upload_url` and `finalize_upload` concern uploads. Two are about links, `get_doc_url` and `get_share_link`, and `get_doc_status` concerns a document's status. The tracking pair is `get_tracking_snippet` and `track_html_page`. These names line up with the plugin's stated purpose of turning content built with Claude into a secure, trackable link.